For nurture, retention and announcements, email is the matching owned channel: low-medium effort, tracked through open rate, click-through rate (CTR) and conversions. Awareness, community and brand building point to organic social, a medium-effort channel tracked through engagement, reach and follower growth. Search engine optimization (SEO), education and thought leadership point to a blog or website, also medium effort, where traffic, time on page and conversions are the typical metrics. All three pairings come from the owned channels table of the Channel Selection Guide in campaign-plan, a skill of Anthropic's marketing plugin.